Before approving engineering time for an extra checking stage in the company's AI code scanner, a head of engineering asks what difference it has made elsewhere.

Anthropic gives figures in its guide "Using LLMs to secure source code", dated May 27, 2026. Across the teams Anthropic worked with, adding an adversarial verifier, an agent prompted to disprove each finding, roughly halved the rate of non-exploitable findings coming out of the discovery phase, where models look for vulnerabilities. Requiring that verifier to also build a proof of concept confirming the exploit brought the false positive rate to near zero.

Anthropic reports that the two steps together helped to significantly reduce the downstream load of triage, where findings are deduplicated and prioritized, and of patching. These results are Anthropic's account of those teams' experience.